# Design note: a small client for Get Bundle Repositories

This note covers an internal tool that snapshots the GitHub access of a Claude Tag Bundle through the Claude API's beta endpoint `GET /v1/organizations/claude_tag/bundles/{bundle_id}/repositories`. The endpoint lists the repositories that the Bundle grants Claude write or read-only access to.

**Headers.** Both `anthropic-version` (a string) and `anthropic-beta` (an array of AnthropicBeta) are optional on this endpoint. The tool sends both from one configuration block, with `anthropic-version: 2026-10-21` and `anthropic-beta: experimental-claude-tag-2026-10-21`.

**Errors.** Four error codes are specific to this endpoint, and each arrives with HTTP status 403. The tool therefore branches on `error.details.error_code` in the response body, not on the status. General Claude API HTTP errors are possible too, so a fallback branch is required. The lookup is written defensively in plain Python:

```python
SPECIFIC_CODES = {
    "api_key_scope_missing",
    "claude_tag_writes_not_enabled",
    "compliance_configuration_restricted",
    "organization_level_scoped_api_key_required",
}

def specific_code(body):
    details = (body.get("error") or {}).get("details") or {}
    code = details.get("error_code")
    return code if code in SPECIFIC_CODES else None
```

A result of `None` sends the failure to general error handling.

**Spelling and order.** Entries in `repositories` and `read_only_repositories` carry GitHub's present spelling, and the tool stores them unchanged. Each list is sorted by code point after lowercasing. When the tool merges the two lists for display, it applies the same rule with `sorted(entries, key=str.lower)`.

**Entry forms.** The parser accepts `owner/repo` and `owner/*`, where the wildcard denotes all repositories that Claude's GitHub App reaches in that GitHub organization. Entries on a GitHub Enterprise host begin with `host/`, so the parser takes the owner and repository from the right-hand end of the string.